**What does a Message Batch's `results_url` look like on the Claude API? I assumed it pointed at some separate download host.**

In the example response of Retrieve a Message Batch it stays on `api.anthropic.com`. The value is the batch's own URL with `/results` added to the end:

```json
"results_url": "https://api.anthropic.com/v1/messages/batches/msgbatch_013Zva2CMHLNnXjNJJKqJ2EF/results"
```

Here `msgbatch_013Zva2CMHLNnXjNJJKqJ2EF` is the ID of the batch, the same string that appears in the response's `id` field. You obtain the field by calling `GET /v1/messages/batches/{message_batch_id}`, which returns a `BetaMessageBatch` object, and the documented way to access the batch's results is to make a request to the `results_url` in that response.